To adopt an updated version of a Claude model, an application that sends a pinned ID such as `claude-sonnet-4-6` has to change the ID in its API requests. The update will not arrive under the old string, because Anthropic leaves the weights and configuration of a released ID unchanged. Updated versions are always delivered under a new model ID.